**Everywhere settings for Claude Tag and Claude Code cloud sessions**

The **Everywhere** settings at **Organization settings > Claude Tag** hold domains that an organization allows. Claude Code cloud sessions can reach those domains through the agent proxy, which carries the requests that commands such as `curl` send. The cloud environment's network access level doesn't change this: the domains are reachable at **None**, **Limited**, and **Full**. This applies only outside the unified HIPAA configuration.